`zoom-rest-api` and `scribe` form a two-skill chain in the partner-built Zoom plugin for Claude. The plugin's `scribe` skill prescribes the chain for cases where Zoom-managed recordings must be re-processed with the developer's own transcript settings. The order is fixed by the work itself: `zoom-rest-api` fetches or downloads the recordings, and `scribe` then transcribes the exported media.